Clicking **Create** isn't always the last button when a Claude Enterprise organization makes an Enterprise Admin API key in claude.ai (**API** under **Organization settings**). In one case you must also click **Confirm and create key** afterward. That case arises when the scopes chosen for the key include `delete:compliance_user_data`. The secret that you then copy and store is shown in full only once.